When something a scheduled Claude Managed Agents deployment relies on has disappeared, the failed run can auto-pause the deployment, and the returned object (beta API) records what went missing. A vanished file resource is reported as `file_not_found_error`, a vanished vault as `vault_not_found_error`, and a vanished environment as `environment_not_found_error`. If the missing item is a skill that the deployment's agent references, the value is `skill_not_found_error`. When a resource is gone but its kind was not reported, the value is `session_resource_not_found_error`. All of these appear in `paused_reason.error.type`:

```json
"paused_reason": {
  "type": "error",
  "error": { "type": "file_not_found_error" }
}
```